Claude Platform on AWS has its rate limits and quotas managed by Anthropic, in contrast to Amazon Bedrock, where AWS manages them. Its capacity comes from a pool kept apart from Amazon Bedrock and from the first-party Claude API. Workloads can run on more than one of these platforms and fail over from one to another.